**Support for the top-level `cache_control` field varies**

The top-level `cache_control` field, which requests automatic prompt caching, is not accepted for every Claude model or on every platform. Where automatic caching is missing, a request that includes the field is rejected, not merely left uncached. Caching there relies on explicit markers only, meaning `cache_control` attached to individual content blocks:

```json
// Last content block of the last user turn
messages[-1].content[-1].cache_control = {"type": "ephemeral"}
```